`OfAlwaysAllow` is the union member that holds an always-allow policy in v2 of the Claude API Go SDK (API version `2026-10-21`). It accepts a pointer to the empty beta struct:

```go
OfAlwaysAllow: &anthropic.BetaManagedAgentsAlwaysAllowPolicyParam{}
```

The struct can be written empty because its only field was a `Type` with one possible value. Structs of that shape also receive a constructor in v2, and for this policy it is `NewBetaManagedAgentsAlwaysAllowPolicyParam()`.